**Giving a 50-minute eval enough room**

Take an eval of a Claude-powered app that usually needs about 50 minutes. Started in the background during `/claude-api hillclimb` with no limit specified, it could be cut off partway, because such commands may be halted at the 30-minute mark. The fix is to state a limit that outlasts the run, for example one hour, which is 3600000 ms and sits below the normal maximum of 7200000 ms. That number goes in the `timeout` setting of the `Bash` call that also carries `run_in_background: true`.